# An approving prompt hook doesn't skip permission prompts

Mei, a QA engineer, added a Claude Code hook that has a Claude model look over each shell command before it runs. She expected that once the model approved a command, the usual permission dialog would disappear, yet Claude Code keeps asking her.

This is how prompt-based hooks are designed. A hook with `type: "prompt"` sends her prompt and the hook's input data to a Claude model, which returns a JSON decision. A reply of `"ok": true` means Claude Code proceeds exactly as it would if the hook weren't there, so any permission prompt that would normally appear still appears. The hook changes the outcome only when it returns `"ok": false`; on `PreToolUse`, for instance, that denies the tool call.

To stop being asked about a specific command, Mei adds an allow rule in the permission system, such as `Bash(npm test *)`.